**I assumed the export bundled my local MCP servers completely, but after importing on my new machine they point at folders that don't exist. And what about the tools I'd blocked?**

An export from Claude Desktop on third-party (3P) doesn't carry the programs that your local MCP servers run, and every server command still contains the paths from the old device. You have two fixes: install the programs at those same paths, or edit the paths in the config file, with the app quit while you edit.

Your tool blocks were lost as well. Anything you blocked on the old device is unblocked on the new one until you redo it. Go to **Plugins > Your plugins > Show all**, select the server, and use its **Permissions** tab.